**Q: When the Clinical Trial Protocol skill classifies my device, what details is it supposed to come back with?**

Five items. Step 2A.1 of the Clinical Trial Protocol skill in Anthropic's anthropics/healthcare repository tells Claude to query the FDA Product Classification Database for the device type recorded in the intervention metadata. From the results Claude is to extract the device class (I, II or III), the product code (the skill's example is "GEX"), and the CFR regulation in the form 21 CFR XXX.XXXX. It also pulls the special controls, but only if the device is Class II, and the device name, meaning the official classification name.